Priya runs infrastructure for a logistics company whose teams reach Claude in different ways: some directly through Anthropic, one through AWS, another through Google Cloud. She wants to describe all of it in code and needs to tell Terraform where each set of resources lives.

The Anthropic Terraform provider, which is in public beta, handles this with its `platform` argument. The argument takes one of four values. `anthropic` is the default and applies when the argument is left out. `aws` selects Claude Platform on AWS, `google_cloud` selects Claude Models on Google Cloud (Anthropic managed), and `bedrock` selects Amazon Bedrock. For the team on AWS, Priya writes:

```terraform
provider "anthropic" {
  platform       = "aws"
  aws_region     = "us-east-1"
  aws_account_id = "123456789012"
  workspace_id   = "wrkspc_01..."
}
```

Note that `aws` and `bedrock` are separate choices, even though both involve an AWS account.